A platform team at a travel booking startup sets up each new environment from a checklist: create a workspace, add a service account, define the agents. Steps get skipped, and nobody can review the changes the way they review code.

Anthropic's Terraform provider lets the team describe Claude Platform resources as code. It launched in beta on December 3, 2026, and installs from the Terraform Registry under this source address:

```
anthropics/anthropic
```

The provider handles two groups of resources. Organization resources include workspaces, service accounts, Workload Identity Federation issuers, and federation rules. Claude Managed Agents resources include agents, environments, vaults, and skills. The startup's checklist touches both groups, so one provider can hold the workspace and service account definitions alongside the agents.